# What can't be undone when you link an EFS workspace to a customer

With Enterprise Frontier Safeguards (EFS, in beta on Claude Platform), a platform company can link a workspace to one customer who holds their own bucket and, if they choose, their own key. Several consequences of this step are lasting, so go through these questions beforehand.

**Are you ready for Access Transparency to stay on?** Creating the workspace with EFS enables Access Transparency for it permanently. It is one of the changes EFS brings. EFS also carries a rule against protected health information, which you should read along with the list of changes.

**Is this the right customer?** You can't swap or remove the linked customer afterward. Giving the workspace and its user profile to a different customer would send that customer's safety data to the original customer's bucket and key, so each pair serves one customer only.

**Is this the right organization for the bucket?** The first attach that succeeds ties the bucket to your Anthropic organization. This holds for Amazon S3 and for Google Cloud Storage.

**Is this the right key?** An attached key stays attached. Archiving the workspace and deleting the user profile still leaves Anthropic's record of the key in place, and you have no way to delete it.

**Does the customer already have a linked workspace?** If so, use the procedure for workspaces already linked to a customer. If not, make a new workspace and shift any existing traffic over.

During the beta, speak with your Anthropic account team before you attach a customer's bucket or register their key.